The algorithmic-art skill in Anthropic's anthropics/skills repository lists five channels through which an algorithmic philosophy, the written movement behind a piece of p5.js art, should show how it manifests. They are computational processes and mathematical relationships, noise functions and randomness patterns, particle behaviors and field dynamics, temporal evolution and system states, and parametric variation and emergent complexity. The skill also requires the philosophy to emphasize four things: algorithmic expression, emergent behavior, computational beauty and seeded variation.